A systems integrator maintains a usage dashboard for a group with many subsidiaries. Its request for cloud Cowork sessions comes back as a 403 with no rows at all, not even for a subset of the subsidiaries.

The place to look is `error.details`. The Compliance API's `GET /v1/compliance/apps/sessions/remote` returns 403 with the `error_code` `organization_compliance_restricted` when an organization's compliance settings do not allow its remote sessions (Cowork sessions in Anthropic-managed cloud environments) to be listed through the Compliance API. The restricted organization can be one that the request covers or the API key's own organization.

No sessions are returned in this case, and the error does not name the organization responsible. The dashboard should therefore report the failure as a restriction and not record zero sessions. A request without `organization_ids[]` covers every child organization the key may read.